**Trusted Devices: scope**

Trusted Devices requires a verified device before anyone can view or steer Remote Control sessions from claude.ai, the Claude mobile apps, or Claude Desktop. Remote Control sessions are Claude Code sessions that run on your machine and are reached from other devices. The setting covers Remote Control in Claude Code and Computer access in Cowork. It leaves regular Claude chat, Claude Code in the terminal, and API usage unaffected.